A case is changing hands at a corporate legal department. The in-house RelativityOne administrator must bring the new team into the case's workspace, take the old team off it, and check the final lineup.

Three tools in the Relativity plugin for Claude manage the groups attached to RelativityOne workspaces. `relone_add_workspace_group` adds a group to a workspace, which fits the incoming team. `relone_remove_workspace_group` removes one, which fits the outgoing team. `relone_list_workspace_groups` lists a workspace's groups, which serves the final check.

These differ from the plugin's tools for putting individual users into groups, such as `relone_add_user_to_group` and `relone_remove_user_from_group`. The administrator is changing which groups a workspace has, so the three workspace group tools are the relevant ones. The plugin's stated uses include both managing workspaces and governing access in RelativityOne.